A desktop agent meant to run on several platforms with Claude Fable 5.2 or Claude Mythos 5.2 can't rely on the older computer use tools. Only Amazon Bedrock lets `computer_20251124` through, and `computer_20250124` is refused everywhere. What both models take, in every place that offers computer use (Claude Platform on AWS among them for Claude Fable 5.2), is the computer toolset:

```json
{"type": "computer_toolset_20260801"}
```